**Q: What changed for hook output and plugin testing in Claude Code 2.1.292? A plugin test of mine that used to pass now fails.**

Stricter testing may explain that. Claude Code 2.1.292 changed `claude plugin test` so that two situations now fail the test instead of passing silently: a failed `expect` inside a hook that the test registered, and a stub answer that the engine refuses. A test containing either problem could have passed on earlier versions.

Hook output handling changed too. Any `<system-reminder>` tags written in a hook's output are escaped before they reach Claude.